Building a list of expected certificate authorities (CAs) and then testing a tunnel against it is how a Claude Enterprise organization finds an unknown certificate or token on an MCP tunnel. The engineer begins with the CAs that installs use. Next come CAs that a proxy might still serve, followed by an allowance for a CA whose fingerprint was never recorded. Only after those three does the Owner compare the finished list with the tunnel's page. This four-step sequence is named "Check each tunnel."